`section` assigns each control in a Security posture response from Claude Platform's Compliance API to one of 10 groups: `identity_access`, `data_privacy`, `capabilities`, `connectors_integrations`, `chats_desktop_mdm`, `cowork_admin_console`, `cowork_desktop_mdm`, `claude_code_admin_console`, `claude_code_managed_settings` and `healthy_adoption`. The set is open to additions. When a value outside this list arrives, the client should handle it as a section of its own.